Before pulling any data from Infor M3, a Claude for Manufacturing skill is meant to read a single file that sets out where M3 differs from Oracle NetSuite. The step is needed because the skills illustrate their ERP work with NetSuite, which came first and so became the running example. The file that collects the M3 differences is `shared/erp-connectors.md`, shared across the whole plugin.